**Are Claude artifacts a web-only thing? I mostly use my phone and Claude Code.**

They aren't limited to the web. You can start an artifact, meaning a document, deck, design, or other piece of work Claude builds with its own page and link, in four places: on the web, in the desktop app, in the mobile app, or in Claude Code. Both of the places you use are covered. On your phone, the Claude mobile app also lets you edit three kinds: a doc, a deck, or a design. Wherever you start one, it is saved on the Artifacts page in the sidebar, so you can open it again from any device.